An operations team wants the Claude API requests of a Rust backend to appear among its OpenTelemetry traces. Anthropic's beta Rust SDK can send one span per request to the tracer provider registered by the application. The Cargo feature that adds those spans mixes two separators, a hyphen before `0` and an underscore before `33`, which gives `opentelemetry-0_33`:

```bash
cargo add anthropic --features opentelemetry-0_33
```